Much of the workday, in Anthropic's account, is spent following what is going on, keeping documents current, and communicating across apps. A senior executive often has staff for those chores, but most people do them on their own. Anthropic gave this gap as its reason for building an agent that could share the load and free time for important decisions and projects. That agent, which came out of research preview in December 2026, is Claude Duet.